**I assumed everything in Claude's Analytics page followed my local time. Does the Breakdown tab use my time zone for its days?**

It doesn't. In the Claude government organization admin portal, the two Analytics tabs treat time differently. **Overview** shows times in your browser's time zone, while **Breakdown**, which is in beta, uses UTC days. When you set **First day** and **Last day** on **Breakdown**, those dates begin and end on UTC boundaries, whatever zone your browser is in. If your local time is offset from UTC, activity near midnight can land on a different calendar date in **Breakdown** than you would expect from your own clock. Keep that in mind when you compare a given date across the two tabs.